**The tunnel client check and the step that follows it**

The tunnel client check applies after a Docker Compose change to a Claude Enterprise MCP tunnel. Run `docker compose logs tunnel-client` and confirm two things: `relay authenticated` appears, and no `at capacity` line does. Failing either one fails the check. Following a change on Compose or on Kubernetes, test the tunnel with a tool call, except when the change was one part of another procedure's steps.